A language-tutoring service polls `/v1/organizations/usage_report/messages` and `/v1/organizations/cost_report`, the legacy Usage and Cost API, and its developer wants to estimate how much of the client needs rewriting for the newer endpoints.

Much carries over to the Usage and Cost Analytics API (in beta): the credential, the `anthropic-version` header, the names `starting_at` and `ending_at`, the `[]` suffix on array parameters, the pagination field names, the token and cost field names, and the usage bucket widths `1m`, `1h`, and `1d`.

Every request must gain one header, which the SDK and the `ant` CLI send automatically:

```
anthropic-beta: analytics-usage-cost-2026-08-24
```

Timing changes too. Legacy usage data typically appears within about 30 minutes, and legacy cost data is daily. The Analytics API typically refreshes within 4 hours and can take up to 24, so any alert that relied on half-hour-old usage needs a longer window.